**Q: I'm reading a draft from Anthropic's clinical trial protocol skill. SUSAR is just a longer way of writing SAE, right?**

They are separate entries. In the example abbreviation list for Step 4 of the clinical trial protocol skill, part of Anthropic's life-sciences repository on GitHub, SAE stands for Serious Adverse Event, while SUSAR stands for Suspected Unexpected Serious Adverse Reaction. The plain AE is Adverse Event.

Several other safety terms appear in the same list. CTCAE is Common Terminology Criteria for Adverse Events, MedDRA is Medical Dictionary for Regulatory Activities, and SOC is System Organ Class. DSMB expands to Data Safety Monitoring Board. These come from the skill's examples, and Claude is told to build the actual list to fit each protocol.